Merging two chats is the headline feature of a grant-writing assistant. The merge code shuffles pieces of content between turns: an attached funding brief sometimes ends up in Claude's turn, and Claude's source-referenced sentences sometimes end up in the writer's turn. On Claude API version `2026-10-21`, merged chats fail.

Messages are made of content blocks, and this version validates where two kinds of them sit. It returns a 400 `invalid_request_error` for:

- a `document` block placed directly inside an `assistant` message
- a `text` block with non-empty `citations` inside a `user` message

The merge produces both. The developer should check the `messages` array before sending: no `assistant` message may hold a `document` block directly, and any `text` block copied into a `user` message must not carry non-empty `citations`. Retrying an unchanged request is pointless, because a 400 is not retryable.